**The CLAUDE.md Management Plugin: An Overview**

The CLAUDE.md Management Plugin is one of Anthropic's own plugins for Claude. It lives at `plugins/claude-md-management` in the claude-plugins-official GitHub repository, which also hosts the `claude-plugins-official` marketplace for Claude Code. The repository's `/plugins` folder holds internal plugins that Anthropic develops and maintains. Isabella He of Anthropic is the plugin's author.

The plugin's subject is the CLAUDE.md file, which serves as project memory. Its tools maintain and improve these files in three ways: they audit the files' quality, they capture what was learned in a session, and they keep the project memory current.

Two tools share this work. They are complementary, and each has its own purpose. One is a skill named claude-md-improver, and the other is a command, `/revise-claude-md`.

The skill looks at the relationship between CLAUDE.md and the code. Its purpose is to keep CLAUDE.md aligned with the codebase, and it does so by auditing CLAUDE.md files against the current state of that codebase. Codebase changes are its trigger, and it is meant for periodic maintenance. The command draws on different material, namely the learnings of the current session, so the pair covers both what has changed in the code and what came up while working.